Personal keys and service account keys are two kinds of API keys that can be created in the Claude Console. Anthropic announced them in its changelog, in an entry that applies to API accounts. Both kinds are tied to an account: a personal key belongs to the user who creates it, while a service account key belongs to a service account.